A Rust program that needs model information through the beta side of the Anthropic Rust SDK can either look up a single model by ID or fetch a page of models. The single lookup goes to `GET /v1/models/{model_id}` and yields `BetaModelInfo`; the method for it is `retrieve`, which takes `ModelRetrieveParams`. Fetching a page goes to `GET /v1/models` and yields `Page<BetaModelInfo>`; that method is `list`, which takes `ModelListParams`. These are the only two methods on `client.beta().models()`, and each result arrives when the call is awaited.

```rust
// params is a ModelListParams; awaiting yields Page<BetaModelInfo>
client.beta().models().list(params).await
```